**Q: Our EFS bucket on S3 has been filling up for a while. Files written under the old expiry keep their original date when I shorten it, don't they?**

They don't. For customer-owned storage on Amazon S3 in Enterprise Frontier Safeguards (EFS, in beta), `ReviewExpiryDays` (`review_expiry_days` in Terraform) is the number of days after which Safety Case files and your team's responses expire, and a new number also applies to files already in the bucket.

Suppose you go from the default of 2,555 down to 90. A file stored 200 days ago is now past the limit and can expire. The lower number can also remove earlier versions of files. Files expire even with an unfinished review, so talk to your Anthropic account team before choosing a low number.